In AWS GovCloud, neither Amazon Bedrock nor Amazon Bedrock (bedrock-runtime) offers Claude's feature for resuming a paused turn. Outside GovCloud both do, although bedrock-runtime supports it through InvokeModel alone and leaves Converse out. The same feature is also offered on Microsoft Foundry, Claude Platform on AWS, the Claude API itself, and both the Google managed and Anthropic managed variants of Claude Models on Google Cloud. Its name is Resumable Messages, and it is a beta on all of these platforms.